**Q: We're developing a gout drug. Where would asset-comps rank allopurinol?**

That depends on your drug's mechanism. In Anthropic's asset-comps skill (anthropics/life-sciences repository), older generics that patients usually try before newer drugs, such as allopurinol in gout or modafinil in narcolepsy, stay at threat Level 2 even if they are also an alternative. If one shares your asset's target or mechanism, it becomes Level 1 as target-specific standard of care (SOC); allopurinol for a new xanthine oxidase inhibitor is the skill's example.

Level 2 means important context and moderate research. It covers Phase II programs, adjacent mechanism programs at Phase II or later, and baseline SOC: treatments the asset would be added to or used after, such as methotrexate in rheumatoid arthritis, and approved drugs now little used.